A software architect at a credit union would like the core programs converted into a language that his younger engineers already know. Leadership rejected the idea years ago as too expensive and too dangerous, and he wants to know whether anything has changed.

Anthropic's article on COBOL modernization compares four approaches: rehosting, refactoring, rewriting and replacing. It says rewriting, meaning conversion of COBOL to a modern language like Java or Python, has the highest payoff of the four and has historically carried the highest cost and risk. Leadership's earlier objection matches that history. The article then claims that the economics of the rewrite path are what AI changes most, because AI automates the code analysis and implementation work while the team concentrates on strategy, risk assessment and business logic.